**Claude reads HubSpot as itself**

When someone asks Claude about a HubSpot deal in a channel, the request to HubSpot does not go out under that person's account. Claude connects with its own credential instead, and the private app behind that credential appears as its own identity in HubSpot's audit log. This is how the HubSpot connector for Claude Tag works in any channel where it is on.